Every week an internal communications lead loses hours making slides match the company brand before the staff meeting. League, the healthcare software company, used to set aside hours or days just to make slides for its all-hands. Signy Roland, League's AVP of AI Transformation, said in Anthropic's customer Q&A that content for the weekly town hall and the company conference now comes out of Claude Design, with League's own design system and branding built in, so people are not spending hours polishing decks anymore. She offered this as one example of a wider shift: "Everyone's roles are blurring." According to Roland, infrastructure teams like compliance, legal and finance are now coding, along with League's COO, and everyone is designing with Claude Design.